Finding a decision maker, discovering an email address, or looking up a contact or a company are all things a user can do from Claude when those records are held in an Attio CRM (customer relationship management system). The claim comes from Attio's listing in the Claude marketplace, which says the Attio integration reaches the whole CRM directly from Claude.